`ThemePicker` is the Claude Code keybinding context for the theme picker dialog, and it has two actions. `theme:toggleSyntaxHighlighting`, bound to Ctrl+T by default, toggles syntax highlighting. `theme:editCustom`, bound to Ctrl+E by default, edits the custom theme that is currently highlighted. A binding block in `~/.claude/keybindings.json` whose `context` is `ThemePicker` maps other keystrokes to these two action names.